In a language-learning app, tutors see a stop button beside each lesson-drafting helper. Sometimes pressing it produces a 400 error, and the developer finds that those helpers had already ended.

The signal to watch in Claude Managed Agents (beta) is `session.thread_status_terminated`, which arrives on the primary thread's stream at `/v1/sessions/{session_id}/events/stream`. It says that a session thread, the place where one agent works, has terminated and accepts no further input. A `user.interrupt` that names such a thread returns a 400 error, so the app should disable the button when the event appears.

The event has several possible causes. The thread may have been archived, or it may have met an unrecoverable error. An advisor thread also terminates once its consultation ends. For that reason the app labels the helper "ended" and does not assume a failure.